**I figured a renewed certificate gets picked up everywhere by itself. Our second Docker Compose host for the MCP tunnel (Claude Enterprise) seems to disagree. What did I miss?**

Renewal is followed by a separate step that puts the new server certificate in use. On Docker Compose, that step is copying the new certificate from the first host to any added hosts, so your second host needs the copy. Don't run the renewal on the added host as a shortcut.

The Helm version of the step is different: delete each pod that's still in `Init`, so that it restarts. With the certificate in use, finish by correcting whatever stopped the daily renewal.